**Briefing: the Cooking with Claude webinar on an SRE incident response agent**

*What it is.* "Cooking with Claude: Building an SRE Incident Response Agent" is an Anthropic webinar that is available on demand. SRE stands for site reliability engineering. Gagan Bhat, from Anthropic's Applied AI team, presents the session and shows how to build an incident response agent with Claude Managed Agents. The agent is wired together end to end, live in the terminal.

*How the agent starts.* The trigger is a webhook, an HTTP request that one system sends to another when an event occurs. In this build, the webhook kicks off the agent with a single API call, and viewers learn to start a session from the webhook payload.

*The series.* The webinar belongs to Cooking with Claude, Anthropic's series of live sessions. In each live session, the authors of a build walk the audience through it and answer questions in real time.

*The material behind the series.* Cooking with Claude is built on Claude Cookbook, a free, open library of practical guides and runnable examples for building with Claude. Every one of them is a complete, working build. Anthropic's Applied AI team writes them, along with community contributors, to show exactly how something is done, end to end, in code that a developer can run and adapt.